Weeks after a travel-itinerary app moved off its old Amazon S3 bucket, the Claude Console still labels that bucket **Draining**. The developer keeps waiting for the label to clear, and meanwhile plans to turn off versioning and remove the lifecycle rules.

In Enterprise Frontier Safeguards (EFS) customer-owned storage, in beta on Claude Platform, **Draining** means that no workspace uses the bucket now but one did. While it shows, five things stay in place: the bucket, its versioning, its lifecycle rules, its KMS key, and its IAM roles. Waiting won't change the label, because **Draining** never ends by itself. It ends when the storage destination is deleted or when the bucket is selected for a workspace again. On Claude Platform on AWS, deletion isn't possible once a workspace has used the destination.